**We don't use `axt-verify`; we built our own checker for the Access Transparency log. What do we owe it when a new leaf version arrives?**

Update it before your transparency log (beta) starts writing that version. A leaf version is the fixed set of event fields encoded in a log entry, and your verifier needs two things.

One is the version's fields. Version `0x02`, for instance, has the 11 required fields of `0x01` plus the optional `user_profile_id`.

The other is the rule for which entries to rebuild: use each version whose fields include every optional field the served event has as a string, every version when it has none, and no other version. An event served with a string `user_profile_id` is therefore rebuilt only under `0x02`.